**Q: Getting `413 Request Entity Too Large` on Zoom Scribe fast mode. My app code must be rejecting the file somewhere, right?**

Probably not. The Zoom plugin's Scribe troubleshooting guide in anthropics/knowledge-work-plugins says the likely cause is a reverse proxy that rejected the upload before the request ever reached your app.

Its known deployment check concerns nginx. If nginx fronts the app, raise the `client_max_body_size` setting so that it matches or exceeds your server-side upload limit. Also confirm that the file fits within the current Scribe fast-mode API limits the guide lists, which are `100 MB` for file size and `2 hours` for duration.